**Q: What's in the Engineering plugin for Claude Cowork? Anything for end-of-sprint work?**

The Engineering plugin gives Claude Cowork skills for postmortems, design docs, on-call handoffs and cost reviews. Two of those skills fit the end of a sprint: `/tech-debt` and `/standup`. They ship already structured to read a closed cycle and a channel window, meaning a span of history in your team's chat channels. They split the output into discussion themes on one side and operational watch-fors on the other, which matches the difference between a retro and an on-call handoff. If your admin manages plugins, the Engineering plugin may not be available to you yet. In that case a plain prompt handles the retro and handoff without it.